**Q: `/design-critique` with no link and no file. What happens?**

The design-critique skill in Anthropic's Design plugin tells Claude to ask you to describe or share your design. That is the fallback among three cases that the skill spells out. When a Figma URL is provided, Claude is instructed to pull the design from Figma. When a file is referenced, Claude is instructed to read it. Only when neither is present does the skill direct Claude to come back to you for the design. A detailed description in words is an accepted form of input, so you can still get a critique without a Figma link or a screenshot.